**Q: My users' overnight scheduled runs keep stalling on approval prompts. As an admin of Claude Desktop on 3P, can I let them turn approvals off for a task?**

Yes, in Claude Desktop on third-party (3P) 20.3155.0 or later. Set the `skipApprovalsEnabled` configuration key to `true`. A user who creates or edits a scheduled task in the Claude tab can then choose **Skip all approvals** under **Permissions**.

Consider the effect before you set the key. Scheduled runs of a task in this mode act without most approvals, and that includes runs when nobody is at the device. Despite the option's name, it covers most approvals and not every one. The key makes the option available, and the user picks it for the task.